A bicycle manufacturer keeps all of its infrastructure on AWS and wants a dealer portal in which Claude answers questions from PDF service bulletins. Three similar-looking options appear in the planning document, and the developer has been treating them as interchangeable.

For PDF support they are not the same:

| Offering | APIs with PDF support | Source condition |
| --- | --- | --- |
| Claude Platform on AWS | Messages API, Managed Agents | None listed |
| Amazon Bedrock | Messages API, Managed Agents | Base64 sources only |
| Amazon Bedrock (bedrock-runtime) | Messages API | Base64 sources only |

All models are covered in each case. A base64 source means that the bulletin is encoded and sent as data in the request itself. A portal built on Managed Agents points to Claude Platform on AWS or Amazon Bedrock. A portal on either Bedrock offering has to send each bulletin as base64 data.